**Q: Is there ever a case where the Anthropic Python SDK throws an error for a retired parameter rather than just warning?**

There is one condition for it. According to CLAUDE.md in anthropics/anthropic-sdk-python, the SDK raises instead of warning only when the old behaviour can't be honoured at all. The guide's example is `reject_unrestricted_paths` in `lib/tools/_deprecations.py`, which raises `TypeError` because neither behaviour the flag used to choose between exists any more. Its error message says what to pass instead. Otherwise the usual path applies: the parameter stays in the signature and keeps working, emits a `DeprecationWarning` when passed, and is removed at the next major version.